**Q: I handle finance, not code, so forgive the basic question. Our engineers say they're going to use the Claude API and asked me to sort out payment. Which system do I do that in?**

Billing for the Claude API is set up in the Claude Console. An organization that wants to build with the API creates a Claude Console account, and billing setup is one of the things done there. Your engineers will use the same Claude Console to create API keys and to experiment with Claude on the Workbench.

The Claude Console is also where an organization adds users to its team. Since you are handling the business side, be aware that access to the Claude API is subject to Anthropic's Commercial Terms of Service.